**Q: I put my MCPv1 TXT record at `_mcp-auth.example.com`, since I figured verification records go on an underscore name. DNS login to the MCP Registry fails. What did I miss?**

The name is wrong. For DNS authentication with the official MCP Registry (in preview), the MCPv1 TXT record belongs at the exact domain you pass to `--domain` in `mcp-publisher login dns`, not at a selector (a prefixed name) such as `_mcp-auth.<domain>`. With `--domain example.com`, publish it at `example.com`. The Registry knows two wrong selectors, `_mcp-auth.<domain>` and `_mcp-registry.<domain>`. If it finds a well-formed MCPv1 record at one of them and none at the requested domain, it returns a specific error identifying the misplaced record.